If someone reports that your Claude Design link won't open, send them an exported file instead, made with Export. On Team and Enterprise plans, whether designs can be shared beyond your organization is an organization owner's decision, which is one reason an outside reviewer may be unable to get in. The Help Center explains who can open a shared artifact.